**Attributes need escaping too**

Escaping only the visible text of a page leaves values inside attributes unprotected. For extra eval and hillclimb pages in the `claude-api` skill's workflow, both positions are covered, and by the same routine: a script generates the HTML and sends each value from disk through one shared function. In this sketch, `escape` stands for that function:

```js
html += `<tr data-id="${escape(id)}"><td>${escape(caseText)}</td></tr>`;
```

An existing script that works this way is `build-report-lite.mjs`.